**Form elicitation checks in Claude chat conversations**

A form elicitation is a Model Context Protocol (MCP) request that Claude builds from a server's schema to collect the person's input during a tool call. In a chat conversation on specification version 2026-07-28, Claude checks `required`, lengths, ranges, item counts, choices, and string formats before it sends an answer. The server should still validate every answer itself. Claude can refuse a form that uses a type or string format the specification doesn't allow, nested objects included, and the tool call can then fail.